**Q: By my count there are four role-based Claude certifications that Claude Partner Network members can earn. Is that right?**

Yes, four is correct. As of Anthropic's announcement of three new role-based certifications, members of the Claude Partner Network can earn these:

1. Claude Certified Associate: Foundations
2. Claude Certified Developer: Foundations
3. Claude Certified Architect: Foundations
4. Claude Certified Architect: Professional

The list covers three roles: Associate, Developer and Architect. Each role has a certification labeled Foundations, and Architect is the only role among the four certifications that also has one labeled Professional. Claude Certified Architect: Foundations came first, and the other three were added to it.